**List Slack Workspaces as a pre-removal check**

List Slack Workspaces, part of the beta Claude Tag API for Claude Enterprise organizations, shows what a channel would fall back to once removed. If Claude must stay off, call it with `include_inherited` set to `true` (`includeInherited` in Java and PHP, `IncludeInherited` in C# and Go) and locate the channel's workspace. A workspace `enabled` setting of `true` means removal would turn Claude back on, so keep the channel. For a channel shared across an Enterprise Grid the check is insufficient: keep that channel and limit Claude in it.